**Q: I found a bug in Anthropic's Long-Horizon Coding Agent Demo. If I send a pull request they'll look at it eventually, right?**

No. The repository anthropics/riv2025-long-horizon-coding-agent-demo is archived. It was built for the AWS re:Invent 2025 demo and is no longer maintained. Its README states that "issues and pull requests will not be reviewed," so neither a bug report nor a patch will get a review. The same notice rules out further updates, bug fixes and security patches. The code of this agent system, which builds full-stack applications from GitHub issues, is provided as-is for reference.